**403 and 409 error codes of Update Bundle Domain**

Update Bundle Domain, the beta Claude API endpoint that changes a Claude Tag Bundle's network rule, reports these codes in `error.details.error_code` of the response body.

HTTP status 403:

- `api_key_scope_missing`
- `claude_tag_writes_not_enabled`
- `compliance_configuration_restricted`
- `organization_level_scoped_api_key_required`
- `remote_sessions_not_enabled`

HTTP status 409:

- `domain_already_exists`
- `slack_channel_set_up_settings_conflict`

The general HTTP errors of the Claude API can also be returned.